**Which benchmark in Anthropic's Claude cost comparisons got checked for memorized tasks?**

SWE-bench Pro, from Scale AI's 2025 paper "SWE-Bench Pro: Can AI Agents Solve Long-Horizon Software Engineering Tasks?" Anthropic's "Optimizing for cost and intelligence" guide describes a recall check for it, where recall means a model reproducing parts of a task from training. The benchmark is public, and a model judge found strong signs of recall on some problems. Anthropic then recounted cost and score comparisons on the subset without those problems. Many other benchmarks in the guide are public as well, so Anthropic advises treating all the comparisons as a guide and confirming them on your own tasks.